# A terminal session, annotated: from Markdown file to agent ID

A developer wants a Claude API agent and the ID needed to start a session with it. She uses `ant apply`, the `ant` CLI command (version 1.30.0 or later) that turns files into resources. Her file is `agents/summarizer.md`:

```markdown
---
name: Summarizer
model: claude-opus-5-6
---

You are a helpful assistant that writes concise summaries.
```

The frontmatter between the `---` lines is the agent's configuration, and the text below it is the system prompt. No field says "agent"; the command infers the kind from the `agents/` directory in the path.

She runs `ant apply agents/summarizer.md` in an interactive terminal, and the plan begins:

```text
Resources will be created with
  credentials   API key (ANTHROPIC_API_KEY)
  host          api.anthropic.com
  organization  1b0c2a4d-6c1f-4f0e-9a57-2e8d1c3b4a5f
  workspace     wrkspc_01JwQvzr7rXLA5AGx3HKfFUJ
```

These lines tell her where the agent will live before anything is created. The plan then lists `./agents/summarizer.md` as `create` and stops at `Apply these changes? (y)es / (n)o / (d)etails`. Typing `d` would display the new agent's fields; for an update, it displays a field-by-field diff. She types `y`.

The command writes `claude-lock.json`, a lockfile with three top-level keys: `version`, `origin` (holding `base_url`, `organization_id` and `workspace_id`), and `resources`, a map keyed by file path. Her entry reads:

```json
"./agents/summarizer.md": {
  "kind": "agent",
  "id": "agent_011CYm1BLqPXpQRk5khsSXrs",
  "version": "1",
  "hash": "d23251c8d99b3613a64f3f8d87f5fad4",
  "stamp": "1"
}
```

The `id` value is what she uses to start a session. She commits the lockfile. When she rewords the prompt next week and runs the same command, the plan will list an update to this agent.